**A step before enabling members' machines for Claude Science**

An Owner whose organization uses customer-managed encryption keys (CMEK) should check two things before opening members' computers or SSH machines to Claude Science code. Is **Chat and Cowork unified** kept off? Does the organization have zero data retention for Claude Code? A yes to either question adds a prerequisite: Claude Science must be set up in Cowork first.